**Looking for a budget option while calling the Messages API**

A developer whose application calls the Messages API directly will not find a dollar-denominated session cap there. The budgeting tool for that API is task budgets, which are advisory, counted in tokens, and used by the model within one agentic loop. The hard US-dollar ceiling goes by the name session budget, and it exists only in Claude Managed Agents (beta), where it is attached when a session is created.